# Incident review: a stale lock after a script was ended

This blameless review describes a hypothetical failure in a Claude Managed Agents session (beta, header `managed-agents-2026-04-01`) with async tools, running in a cloud environment. With async tools, the agent starts scripts, and the scripts make calls such as `bash`.

**Summary.** One thread had two open scripts. Script A collected many large results. Script B ran a `bash` command that created a lock file and rewrote an index. The agent got an error, script B was gone, and the lock file and a half-written index remained.

**Why B ended although A held the data.** The memory limit covers all of a thread's open scripts together, counting each script, its data, and its open calls. Past the limit, the server ends one or more scripts and closes their open calls. The script that ends might not be the one that crossed the limit.

**Why earlier runs passed.** The limit isn't constant. It can be lower while other threads or sessions use a lot of memory.

**Why the lock stayed.** When the server ends a script at the memory limit, it also ends the script's running command and the background processes that the command started. The command gets no chance to clean up. The same thing happens when the agent itself ends a script.

**A second defect.** The retry assumed that an earlier `cd` and an exported variable were still in effect. The working directory and environment variables can carry over between calls, even across scripts, but the shell can restart at any time.

**Actions.**

1. Keep less data in open scripts at once.
2. Have the index job check for leftover locks and partial files when it starts.
3. Set the directory and variables inside every `bash` call that needs them.